Sketching the accounts table for a used-book marketplace, a developer adds a column to record which kind of user identifier Claude sent, plus a code branch for each kind. The reason is a line in Claude's published login configuration that names two kinds.

The column and the branch are unnecessary. The discovery document for signing in with Claude, which is in beta, does list two subject types:

```
subject_types_supported   public, pairwise
```

An app, however, always receives a pairwise `sub`. The `sub` value is a claim in the ID token, which the app gets when its `scope` includes `openid`. The appearance of `public` in the list doesn't mean that the marketplace will ever be sent a public one, so its code can treat every `sub` from a Claude sign-in as pairwise.